**Q: If a company reports in February 2026, can't I just call that Q4 2025?**

A: Not safely. Many companies have non-standard fiscal years, so the calendar date of a report does not tell you its fiscal quarter. The `earnings-preview-single` skill in the S&P Global plugin of Anthropic's `anthropics/financial-services` repository tells Claude never to infer the quarter from the calendar report date, and it uses Walmart as the example. Walmart's fiscal year ends Jan 31, so a Feb 2026 report covers Q4 FY2026. Both Q4 2025 and Q1 2026 would be wrong labels. The skill instead takes the quarter exactly as it appears in the earnings call name, such as "Walmart Q4 FY2026 Earnings Call".